**Q: My understanding is that `--approve-harness` snapshots the entire project, dependencies and all, for the Claude API skill's eval runner. So a modified package would get caught?**

The coverage is narrower than that. Running `runner-scaffold.mjs` with `--approve-harness` records a sha (a hash) over three things: the runner file, any lockfile sitting beside it or in the directory it is run from, and the files listed in `_state.json.harness_paths`. It does not cover `node_modules/`, so a package edited in place there goes unnoticed. Other project files are also outside the digest unless they appear in `harness_paths`. Treat the sha as a change detector for exactly those digested files, and remember that the flag is passed by the human user, never by the agent.